**Q: PDFs and chart images show up in my Claude agent's eval runs. My trace files are huge now, and the report is full of gibberish. What went wrong?**

You're most likely embedding raw base64 or binary data in the trace text, which bloats the file and renders as noise. When hill-climbing a Claude-powered app (repeatedly changing it and re-scoring it on a fixed eval), write each payload to its own sidecar file, then put a markdown reference at the point in the turn where the payload appeared. Images use this form:

```markdown
![](<path from flow root>)
```

Anything else, such as a PDF, gets an ordinary link. The report then shows a thumbnail for each image, and the analyzer (the subagent that reads traces to propose changes) can still open the real file.